**Does every full rebalance prep in Claude for Financial Advisors automatically compare how the current and proposed portfolios performed?**

No. The portfolio-rebalance-review drift-analysis template in Anthropic's Claude for Financial Advisors plugin includes the performance comparison only when two conditions are both met: the advisor asked for the current-against-proposed comparison, and the proposed book was saved. When it does appear, under "Before / After", it covers the periods for which both books have history and reports the difference between them. If a recently added holding narrowed the shared window, the comparison must say how short that window is.